A North Star metric, as the metrics-review skill in Anthropic's Product Management plugin defines it, is the single metric that best captures the core value a product delivers to users. The skill sets four criteria. It should be value-aligned, moving when users get more value. It should be leading, predicting long-term business success such as revenue and retention. It should be actionable, meaning the product team can influence it through its work. It should be understandable, so everyone in the company grasps what it means and why it matters.